A media company's headline generator calls Claude through Amazon Bedrock, and a sister team uses Claude Models on Google Cloud (Google managed). A developer consolidating audit data looks in the Anthropic feed for records of human access to that traffic and finds nothing for either team.

Both are partner-operated platforms, and Access Transparency does not cover them. Access Transparency is the capability that records Anthropic personnel's views of covered content as `anthropic_access` activities in the Compliance API Activity Feed. For Amazon Bedrock and for Claude Models on Google Cloud (Google managed), customers refer to those platforms' own transparency controls. Similar names call for care here. Claude Platform on AWS and Claude Models on Google Cloud (Anthropic managed) are different offerings, and Access Transparency can turn on for workspaces there. The developer should confirm exactly which offering each team uses.